"No secrets" and "nothing revealing" are different claims, and only the first is true here. When the beta Anthropic Terraform provider manages organization resources, a plain-text record builds up of workspace and service account layout and of federation issuers and rules. Using either the `anthropic_organization_users` or the `anthropic_organization_user` data source adds each member's name, email and role. The record that shows which people and service accounts can act in the organization is your Terraform state.